**Can code find out which tags new projects must have?**

It can't: the Claude Admin API gives no sign of which project tag keys are required. That matters because an Admin API key with the project tag scopes (beta) is able to remove such a key's value, something claude.ai denies to people, who may only change it. The requirement itself comes from an organization owner using the claude.ai tags page, which is also the place to allow a tag key on chats and sessions or require it on new ones.